Standalone Claude Design, at claude.ai/design, may be where your design system lives, and in that case Claude Slides can't build with it yet. The design system has to be migrated first so that Claude can apply its fonts and colors to a deck. One person can migrate every design system in the organization, working from the Artifacts page.